**Which link to follow: a guide to the references in the claude-code-playground Code of Conduct**

CODE_OF_CONDUCT.md sets the behavior standards for anthropics/claude-code-playground, the GitHub repository where the Anthropic DevRel team shares Claude Code setups, skills and demos. The file ends with links to outside pages, and each one answers a different need.

**You have a common question about the code of conduct.** Open the Contributor Covenant FAQ, which the playground's Code of Conduct names for this purpose: https://www.contributor-covenant.org/faq.

**You want to read it in another language.** The file points to https://www.contributor-covenant.org/translations, where translations are available.

**You want the text that the playground's document was based on.** Go to https://www.contributor-covenant.org/version/2/1/code_of_conduct.html. That address holds version 2.1 of the Contributor Covenant, the version from which the claude-code-playground Code of Conduct was adapted. The Contributor Covenant homepage, also linked in the file, is https://www.contributor-covenant.org.

**You want to trace the graduated consequences.** The playground's Code of Conduct includes Community Impact Guidelines, which community leaders use to determine what follows a violation. They begin with Correction, a private written warning, and continue through Warning and Temporary Ban to Permanent Ban. Mozilla's code of conduct enforcement ladder inspired those guidelines, and the file links it at https://github.com/mozilla/diversity.

**You want to report unacceptable behavior.** None of the attribution links above is listed for that. The Code of Conduct says that reports may go to the maintainers listed in the repository's CODEOWNERS file or to GitHub through its content reporting tools.